**Q: I'm new to enterprise AI agents and heard that Box and Anthropic did a session together. What was it, and can I still watch it?**

You can. The session is a webinar called "AI agents in the Enterprise: Leadership lessons and demos from Box and Anthropic," and claude.com offers it on demand. Leaders from the two companies presented it as a technical deep dive into AI agents. Its format paired practical leadership lessons about building and scaling sophisticated agents with hands-on demos. The featured speakers were listed as Michael Gerstenhaber, Head of Product Management at Anthropic; Barry Zhang, Member of Technical Staff at Anthropic; and Ben Kus, CTO at Box.